Hand-written HTTP requests to Anthropic's Admin API can carry an API key in whichever of two headers is convenient, because the API accepts both `x-api-key` and `authorization: Bearer`. A bearer header therefore does not prove that an OAuth token is in use. When the request comes from an Anthropic SDK or the `ant` CLI, the key travels as `authorization: Bearer` if that release sends API version `2026-10-21`.